One event per iteration, until none are left: that is how a Rust program works through a streamed Claude response. The Claude API Rust SDK pattern declares the stream with `let mut stream`, then asks it for the next event at the top of a `while let Some(event)` loop. Control moves past the loop once there are no more events. The method that fetches each event is `try_next()`, written as `stream.try_next().await?`.

```rust
let mut stream = client.messages().create_stream(params).accumulate().await?;
while let Some(event) = stream.try_next().await? {
    // handle this event
}
let message = stream.final_message().await?;
```